**I have an active Claude subscription, so Claude Code always uses that, right? The old API key in my `.zshrc` shouldn't matter.**

It can matter. When `ANTHROPIC_API_KEY` is exported in your shell profile or loaded from a `.env` file, Claude Code's requests can use that key in place of your active subscription. That's how a subscriber can end up seeing `Your ANTHROPIC_API_KEY belongs to a disabled organization`: the leftover key was sent, and its organization is disabled. Run `/status` inside Claude Code to see which authentication method is active. If it's the old key and you want your subscription, unset the variable, remove the `export ANTHROPIC_API_KEY=...` line from `~/.zshrc`, and relaunch `claude`.